The IP Counsel Plugin (`ip-legal`) in Anthropic's claude-for-legal repository does not draft patent claims. Its README gives the reason: patent prosecution with claim strategy "is a specialist craft that needs a patent agent or patent attorney and should not be outsourced to a generalist tool." The README limits the plugin's patent work to four things: freedom-to-operate (FTO) triage, which asks whether a product is blocked by someone else's patent; IP clause review in agreements; portfolio renewal tracking; and infringement triage.